**How a browser tool call and its configuration share one name**

In the Claude Messages API, the browser toolset is a group of member tools, each performing one action in a browser, such as scrolling, typing or pausing. A call to a member appears as a `tool_use` block, and the blocks for all members have the same six parts. The `type` is the fixed string `"tool_use"`, the `id` is a string, and the `caller` is a `ToolUseCaller` that records which party invoked the call: the model directly, or a server tool on its behalf. The `input` object differs from action to action. The `name` identifies the action, with values like `"scroll"`, `"type"`, `"key"` and `"wait"`, and `toolset_name` is `"browser"`. `BrowserScrollToolUseBlock` and `BrowserWaitToolUseBlock` are two instances of the pattern.

That `name` string is also the key used in configuration. The object `BrowserToolsetConfigs` holds per-member settings for `browser_toolset_20260801`, with one optional field for each member tool. Each field is keyed by the member name, which is exactly the name that the member's `tool_use` blocks carry, so settings for the tool whose blocks say `name: "wait"` go under the key `wait`.

Individual members have their own config override types. `BrowserWaitConfig` holds the overrides for `wait`, `BrowserTypeConfig` those for `type`, and `BrowserTripleClickConfig` those for `triple_click`.

Two rules govern the keys. Any member of the toolset is accepted as a key, and a member whose key is missing keeps its defaults. A key that matches no member is rejected, since the set of fields is the complete list of members for this toolset version.